# Design note: Claude Cookbook starting points for a security and on-call team

**Purpose.** This note matches three recurring jobs to Claude Cookbook recipes and records one design question that depends on the model.

**Job 1: finding bugs in C code.** The starting point is "The vulnerability detection agent" (April 2026), which is built with the Claude Agent SDK. The agent first threat-models a C target, then hunts for memory-safety bugs with built-in file tools, and finally triages what it found into a structured report.

**Job 2: investigating indicators of compromise (IOCs).** "Threat intelligence enrichment agent" (April 2026) fits here. Its agent investigates IOCs autonomously. It queries several threat intel sources, cross-references their findings, maps them to MITRE ATT&CK and produces structured reports meant for SIEM and SOAR integration.

**Job 3: responding to alerts.** For the on-call flow, the reference is "Build an SRE incident response agent with Claude Managed Agents" (April 2026). Once an alert fires, the agent reads logs and runbooks, pinpoints the root cause and opens a fix PR. Merging waits for human approval, so the on-call engineer keeps the final step. This recipe runs on Claude Managed Agents, whereas the vulnerability agent uses the Agent SDK.

**Design question: classifier blocks on Claude Fable 5.** Requests to Claude Fable 5 can be blocked by a safety classifier. If the team chooses that model, the recipe to study is "Classifier fallback and billing for Claude Fable 5" (June 2026). It shows how to detect a block and fall back to Opus 4.8, and it offers two routes: server-side fallback, or client-side fallback through the SDK. Streaming behavior is covered too, along with the billing changes that were new in June 2026.